**Comparison: Claude's voice mode controls on a phone and on a computer**

In voice mode, you speak your prompts to Claude and listen to voice responses, which helps when your hands are occupied. You can also go back and forth between typing and speaking inside one conversation. The controls are placed differently on mobile than on the web and Claude Desktop.

| | Mobile (iOS and Android) | Web and Claude Desktop |
|---|---|---|
| First step | Open the Claude app | Log in and start a new chat |
| Control that starts voice mode | Sound wave symbol next to the microphone icon, in the text input field | Sound wave symbol in the lower right corner of the chat window |
| Next | Choose a voice and start speaking | Start talking, and the prompt fills the chat input automatically |
| Changing the voice later | The gear, while in voice mode | Settings > Capabilities, under Voice settings |

On a computer, Claude responds after you finish telling it your prompt, and it remains in voice mode until you click "Stop" in the chat window's lower right corner. When Settings > Capabilities has no Voice entry, the voice options are in Settings > General. Each option plays a preview on one click and stops it on the next.

On a phone, the gear sits in the top right corner, except that iPhone shows it at the bottom left in some chats. It lets you choose the speed as well as the voice.

Claude presents several voices when you first start voice mode, and each language has voices of its own.